At a university research lab, workstations carry two copies of OpenSSH: the one that shipped with the system and a build that the lab's administrator maintains. The lab runs Claude Desktop as a third-party (3P) deployment, and which copy handles SSH sessions depends on how each researcher ordered their PATH. He has been fixing PATH entries one machine at a time.

The `sshClientPath` setting removes that guesswork. Claude Desktop v1.46388.1 added it in beta for 3P deployments on 2026-09-04. Its value is the absolute path of the OpenSSH program the app runs for SSH sessions. When it is unset, the app uses the first `ssh` on the user's PATH, which explains the differences between workstations. He sets the key to the absolute path of the lab's build.